**What does the build-env.md sample command specify for when its validations succeed?**

In the plugin-dev command-development skill for Claude Code, the `build-env.md` example first validates the environment argument, the build script and the configuration file. For the case where all of those validations pass, it gives these instructions:

```markdown
If all validations pass:

**Configuration:** @${CLAUDE_PLUGIN_ROOT}/config/$1.json

**Execute build:** !`bash ${CLAUDE_PLUGIN_ROOT}/scripts/build.sh $1 2>&1`

**Validation results:** !`bash ${CLAUDE_PLUGIN_ROOT}/scripts/validate-build.sh $1 2>&1`

Report build status and any issues.
```

The `@` reference loads the JSON configuration named after the environment argument `$1`. Two inline bash lines follow: `build.sh` executes the build and `validate-build.sh` produces the validation results, each receiving the environment name. Claude is then asked to report the build status along with any issues.